**Incident review: a custom tool that ran twice after a network outage**

*System.* A TypeScript worker drives a Claude Managed Agents session and executes a custom tool that files tickets. The agent requests a call with an `agent.custom_tool_use` event, and the worker answers with `user.custom_tool_result`.

*First failure.* The worker's original recovery code just reopened the event stream. Because the stream is SSE and has no replay, the new connection began from "now", and a tool request emitted during the outage never reached the worker. No error was raised. The on-call engineer saw the status `idle` and assumed the job had finished. That inference is unsafe: `idle` by itself does not show that a turn is over. The `stop_reason` of the latest idle event decides it, and here its type was `requires_action`.

*Second failure.* The hotfix read the history with `client.beta.sessions.events.list(session.id)` and executed every tool call it found, including calls completed an hour earlier. Duplicate tickets followed.

*Corrective actions.*

1. On reconnect, open the stream, read the history, then tail the stream, deduplicating on event ID.
2. Sort the tool calls found in the history. Do not start a call that already has a result. Do not start a call that the worker's own record shows it began. Answer all the others. Async tools have separate reconnection guidance, and this worker does not use them.
3. Pass over history entries that are still queued, and do not add their IDs to the seen set:

```ts
if (!event.processed_at) continue
```

An entry without `processed_at` has not finished processing, and the live stream delivers it once it has.